The Import and export page in Claude Desktop Settings, for Claude for Government users, is where the Export button appears for saving your data to a zip file before a move to a new computer. If the page has no Export button, take two steps in order. First update Claude Desktop, then ask your administrator. Moving data between computers is an optional feature that an administrator can turn on, and it requires an up-to-date app.